# Design note: a "sharing and Slack" panel built on the Compliance API

**Goal.** An internal admin dashboard needs one panel that shows how members can share work and reach Claude from Slack. The data comes from `GET /v1/compliance/organizations/{organization_id}/settings`, which returns an organization's enforced settings without member role limits.

**Chats get four rows.** A single row would hide distinctions that the API reports separately. `claude_ai_chat_sharing_enabled` tells whether members can share chats. `claude_ai_chat_external_sharing_enabled` tells whether recipients can be outside the organization, and `claude_ai_integration_sharing_enabled` tells whether chats that use connectors can be shared. The row for `claude_ai_chat_org_sharing_enabled` reads "allowed unless otherwise restricted" when true, because another restriction can prevent sharing a chat with everyone in the organization.

**Data artifacts get a qualified row.** When `claude_data_live_sharing_enabled` ("Live sharing", under "Data") is true, an editor can let viewers in the organization run a Data artifact's queries using the editor's connector access. Such viewers see results even though they have no access of their own to the data source. The row carries a footnote, since Access Transparency or organization-wide zero data retention might block the feature despite a true value.

**Slack rows are titled "Claude Tag".** The product's flags use `claude_in_slack_*` names. `claude_in_slack_enabled` covers use of Claude Tag, and `claude_in_slack_direct_messages_enabled` covers direct messages to it. `claude_in_slack_verified_domain_required` is a requirement rather than a permission: true means that connecting Slack to a Claude account in the organization needs a Slack email address on a verified domain.